**All our risky tools are on `always_ask`, and a background worker confirms the requests. Are we covered?**

Only if that worker puts each request in front of a person. In Claude Managed Agents (beta), `always_ask` holds a tool call for your approval, and `auto` can pause one too. A client that allows every paused call without showing it to a person makes the policy the same as `always_allow`, the setting that runs calls with no approval at all.

Review each paused call before you allow it. If the volume is more than people can handle, use `auto` on most tools so the server evaluates those calls, and keep `always_ask` for tools that need a person, such as ones that move money or make changes outside the sandbox that you cannot undo.